Zoom QSS (Quality of Service Subscription) delivers its telemetry as webhook events. According to the QSS monitoring use case in the partner-built Zoom plugin for Claude, the frequency is about one event per minute for each participant, and the data is retained for 7 days via the Webhook Logs API. The products covered are Zoom Meetings, Webinars and Phone.